With only the required fields in its definition, the Claude Messages API's beta advisor tool puts no limit on how often the executor model asks for guidance. Each answer can run up to the advisor model's own output cap, and prompt caching of the advisor's transcript stays off.

```json
{"type": "advisor_20260301", "name": "advisor", "model": "claude-opus-4-8"}
```

Changing those three behaviors means adding the matching optional parameter: `max_uses` for the call count, `max_tokens` for output length, and `caching`, whose default is `null`, for the cache.